**Who supplies the browser when Claude reads a website?**

The developer does. Say an application needs Claude to move through an online train timetable, read the departures and interact with the search page. That work takes place in a browser that the developer runs, and the Claude Platform feature for it is the browser use tool. If the job were instead to control a desktop computer environment through the Messages API, the matching feature would be the computer use tool.